**Field index for Claude Managed Agents events**

An event's `type` says what happened in a Claude Managed Agents session. The detail sits in other fields, which this index lists along with the events that carry them.

`budget`: A `session.updated` event is sent when an update to the session changed at least one field, and it includes only the fields that changed. The value `budget: null` in that event means the session's budget was removed.

`evaluated_permission`: This field appears on all three kinds of tool call. For a built-in tool (`agent.tool_use`) and an MCP tool (`agent.mcp_tool_use`) the value is `allow`, `ask` or `deny`, usually with an `evaluation` field beside it. For a custom tool (`agent.custom_tool_use`) the client reads the field to learn whether to run the call and send `user.custom_tool_result`.

`result`: A workflow run delivers it on `workflow_run.status_ended`. The event `workflow_run.error` has another job: the server uses it to report an error of a run, and also to report a start that it refused.

`stop_reason`: It explains why work stopped. Look for it on `session.status_idle` for the whole session and on `session.thread_status_idle` for one thread. Threads have three more status events, `session.thread_status_running`, `session.thread_status_rescheduled` and `session.thread_status_terminated`. Thread status events show up mostly in multiagent sessions.

`to_session_thread_id` and `from_session_thread_id`: These identify the other end of a message passed between threads of a multiagent session. The first is on `agent.thread_message_sent`, and the second is on `agent.thread_message_received`.